A platform engineer at an e-commerce company wrote an internal validator that checks every tool definition before a request goes to the Claude Messages API. She is adding the entry that lets a fast model consult a stronger one, and needs to know which keys the validator should let through. That entry is the advisor tool (beta header `advisor-tool-2026-03-01`), with an executor model doing the work and an advisor model supplying guidance.

Its own parameters are `type`, `name` and `model`, all required, plus the optional `max_uses`, `max_tokens` and `caching`. In addition, it accepts the four generic properties that any tool definition can carry: `cache_control`, `allowed_callers`, `defer_loading` and `strict`. Her validator should allow all four on the advisor entry as it does on other tools. It should also keep `caching` and `cache_control` as separate keys, since `caching` is the advisor's own switch for caching its transcript.